**Timeouts and lost connections in Rust Claude API code**

A client timeout has two spellings in the Claude API Rust SDK, depending on when it happens. During a call it is `CallError::Timeout(error)`, and once a stream is underway it is `StreamError::Timeout(error)`. Connection failures split the same way, into `CallError::Connection(error)` and `StreamError::Connection(error)`. An error that arrives as an event within the stream is a separate case, matched by `StreamError::Event(error)`.

```rust
match call_err {
    CallError::Timeout(error) => { /* SDK stopped waiting */ }
    CallError::Connection(error) => { /* connection failure */ }
    _ => {}
}
```